# Code review: a shell helper for a Docker Compose restore

A colleague proposed this helper for self-hosted Claude Managed Agents on Docker Compose, to run right after the database backup is restored:

```bash
export ANTHROPIC_API_KEY="$MY_KEY"
docker compose up --build -d
```

**Line 1: remove it.** Compose hands `ANTHROPIC_API_KEY`, `ANTHROPIC_AUTH_TOKEN` and `ANTHROPIC_BASE_URL` from the shell to the `cma-server` service, so the terminal must have none of them set. `CMA_SANDBOX_WORKSPACE_KEEP`, the workspace retention setting, overrides `.env` when it is exported, so note its value and clear it as well:

```bash
unset ANTHROPIC_API_KEY ANTHROPIC_AUTH_TOKEN ANTHROPIC_BASE_URL
echo "$CMA_SANDBOX_WORKSPACE_KEEP"   # note this value if it is set
unset CMA_SANDBOX_WORKSPACE_KEEP
```

If the stack uses an exported `COMPOSE_FILE`, export it in this terminal too.

**Missing: key handling.** When the server API key was replaced, set `CMA_SERVER__API_KEY` to the new key in the `.env` of the release being started, before any server starts. Otherwise the old key works again. When the encryption key was rotated since the backup, give the server both keys. Keys revoked after the backup must be revoked a second time once the servers run.

**Line 2: right command, wrong moment.** It brings up the whole stack while the restore has undone every pause made since the backup. The restore stops before its "Start the old server" step, and then only the `cma-server` service starts, joined by the `lb` load balancer if you use `docker-compose.scale.yml`.

**Where line 2 belongs.** Run `docker compose up --build -d` from the same terminal after agents are paused again, `/workspace` files are copied, retention is `0` in `.env` and workers are started. Don't swap in `docker compose start`, which keeps the old retention value.